**The Claude Ultra Plan: An Overview**

Ultra is one of Anthropic's paid Claude plans, and it is sold to individual consumers. A company or other organization that wants several colleagues working with Claude together should look at the Team and Enterprise plans instead.

Longtime subscribers may know the plan by an earlier name. What used to be the Max 20x plan is now called Ultra. People who already held a Max 20x subscription are moved to Ultra automatically, and their price does not change.

A web subscription to Ultra costs $200 per month. That figure covers web subscriptions only, because the price on mobile may differ depending on the app platform. Anthropic can also change prices and plans at its discretion.

Several capabilities come with the subscription. Developers get Claude Code, which supports terminal-based coding workflows, under the same unified subscription as the rest of the plan. Subscribers also receive priority access, which places them among the first to try new models, features, and products.

For work outside the terminal, Ultra supports longer, multi-step tasks. A subscriber can hand Claude a report, a spreadsheet, or a presentation, and Claude keeps working on it in the background. An independent consultant, for example, could assign Claude a slide presentation and then turn to a coding job in Claude Code, with both activities covered by one Ultra subscription.